**If I destroy my Claude Tag channel resource, can I recreate it later and pick up where Claude left off?**

You can't get the old state back. Destroying `anthropic_beta_claude_tag_slack_channel` does more than drop Terraform's record of the channel: it removes the channel from Claude Tag, together with its sessions and memory, and the removal can't be undone.

Treat a destroy of this resource as permanent data loss for that channel's Claude Tag history. If your actual goal is to stop managing the channel with Terraform while leaving it set up, use a `removed` block in place of a destroy. The Claude Tag API behind the resource is in beta and is available to Claude Enterprise organizations only.